# Decision guide: should your Claude tool loop stream?

A tool loop on the Claude Messages API can receive each response finished or receive it piece by piece. In Python, `client.messages.create(...)` gives the first behavior and `client.messages.stream(...)` gives the second. This comparison is based on September 2026 code for Claude Sonnet 5 (`claude-sonnet-5`), and results may differ on newer models.

Both methods deliver a response made of content blocks. There is one block for every stretch of Claude's text and one for every tool call, and a tool call's block has the type `tool_use`. The difference is when your code can see them.

| | Without streaming | With streaming |
|---|---|---|
| When your code sees the response | Only once it is finished | Piece by piece, before it is finished |
| What the UI can show while Claude writes | Nothing new | What is happening, such as the tool Claude picked |
| Example screen | "thinking..." until the answer comes | "Looking up project..." as soon as Claude picks the tool |

**Is a person waiting at a screen?** One question from a user can cover several steps: Claude chooses a tool and writes its input, your code runs the tool, and Claude writes the answer. In a loop that sends each request and waits, that user may watch a spinner for around eight seconds. Streaming addresses this case.

**How much code has to change?** The request call changes, and you add code that updates the screen as events arrive. At the end of the stream, `stream.get_final_message()` hands back the finished response as the same kind of object that `client.messages.create(...)` returns, which leaves the remainder of the loop untouched.